A Claude Code mod can restrict who approves a tool call that it asks about, so that approval comes only from the permission dialog or from a host's callback. If there is nobody to ask, the request does not go through: it is refused with the mod's own reason. This option arrived in Claude Code 2.1.304 on October 19, 2026. A mod turns it on by putting `decider: "person"` in the answer that its hook gives to the `tool.check` event.